**Q: We're moving users to a different store listing of Claude for M365, and it has a new add-in ID. Do we need to plan for everyone starting from scratch?**

No such planning is needed, because the stored data carries over. Moving to a different Claude for M365 store listing, or to one published with a new ID, leaves the data on each device intact. A new listing means a new add-in ID, and it does not mean new storage.

The embedded browser in Office looks up storage by the page's scheme, host, and port, and never consults the add-in ID. Every Claude for M365 listing is served from `https://pivot.claude.ai`, so the new listing opens the store that the old one used.